The first question at a ski-rental desk assistant gets an answer, and the follow-up gets a 400. The developer did clear the instructions and tool list for follow-ups, but the JSON serializer writes unset fields out:

```json
"system": null,
"tools": null
```

The assistant uses message threads, a beta feature of the Claude Messages API (header `message-threads-2026-08-12` on every request) that keeps the conversation on the server briefly. On a continue request, the one with `"thread": {"type": "continue", "previous_message_id": "<previous response id>"}`, sending `system` or `tools` at all returns a 400, and `null` counts as sending.

Both keys have to be absent from the body. They belong on create requests, marked `"thread": {"type": "create"}`. That covers the first call and any replay, where the app resends the full conversation to start a new thread.